**Q: Could someone show me a curl command for listing members' personal preferences with the Claude Compliance API? I'm not sure which headers to send.**

This request calls the beta endpoint for an Enterprise organization:

```bash
curl https://api.anthropic.com/v1/compliance/organizations/$ORG_UUID/user_preferences \
    -H 'anthropic-version: 2026-10-21' \
    -H "Authorization: Bearer $ANTHROPIC_COMPLIANCE_API_KEY"
```

Set `ORG_UUID` to the organization's UUID and `ANTHROPIC_COMPLIANCE_API_KEY` to your key. The command sends the version header `anthropic-version: 2026-10-21` and passes the key as a bearer token in `Authorization`. The endpoint's listed headers are `anthropic-version` and `x-api-key`, and `x-api-key` is optional, which is why this command can leave it out. A Console organization or a Team plan organization receives a 404.